**Wrapping text so Claude on Bedrock can receive it**

A piece of conversation text needs a speaker and a container before it goes to Claude on Amazon Bedrock. In Python, the text sits in a block such as `{"text": text}`, that block goes inside a list under `content`, and `role` marks the speaker as "user" or "assistant". An earlier reply from Claude is recorded this way:

```python
assistant_message = {
    "role": "assistant",
    "content": [
        {"text": text}
    ]
}
```

The resulting dictionary is the message structure that Bedrock's `converse` call takes.